**Q: People keep telling me to turn on streaming for my chat app. Does it actually make Claude finish faster?**

Its main effect is on how long the wait feels. Streaming on the Claude API sends the reply as it's generated, as a series of events that each carry the next piece of text or tool input, and your app shows each piece as it arrives. The user starts reading at the first token instead of waiting for the whole reply, so the perceived wait shrinks even when total time stays the same. Stream whenever a user watches the reply arrive, which describes a chat app.

Streaming helps only once output tokens are being emitted. With thinking on and its `display` field at the default `"omitted"`, the screen stays empty until the model finishes thinking.